The variable `ANTHROPIC_WORKSPACE_ID` reaches the Workload Identity Federation exchange in `ant`, the Anthropic CLI for the Claude API, only by way of a profile. Federation is the sign-in method for non-interactive workloads such as CI, servers and containers. With no profile, `ant` leaves the variable out of the exchange, so a federation rule that needs a workspace ID doesn't receive one. Store the ID as `workspace_id` in a federation profile, then select that profile by name:

```sh
ANTHROPIC_PROFILE=<name> ant models list
```